**Q: New to Claude Managed Agents. When I create a session, examples pass the agent sometimes as a string and sometimes as a dict. What are my options?**

A session is a stateful interaction with an agent you created earlier, and the `agent` parameter says which one. It accepts three forms:

1. A string agent ID, such as `"agent_abc123"`, which uses the agent's latest version.
2. An object `{"type": "agent", "id": ..., "version": ...}`, which pins the session to an explicit version.
3. An object with `"type": "agent_with_overrides"`, which replaces parts of the agent's configuration for that single session.

Pick the string when you want the newest configuration, the pinned object when you need reproducibility, and the overrides form when one session needs something different, such as another model, without creating a new agent version.